Halfway through a three-variable inequality, a high school contestant wants to cut down her casework by declaring which variable is smallest and which is largest. She is unsure whether a grader would accept that shortcut.

The solver heuristics of Anthropic's math-olympiad plugin, in solver_heuristics.md, list this move as "Symmetry → WLOG", where WLOG stands for "without loss of generality". If the problem is symmetric in x, y, z, the solver can assume x≤y≤z. The condition is stated directly: "But only if the conclusion is ALSO symmetric." So she has two checks to make before writing the assumption down. The problem must treat x, y and z symmetrically, and the statement being proved must do so as well. If the conclusion singles out one variable, the ordering cannot be assumed.